The Adspirer Ads & Performance Marketing Agent, a paid media plugin on the Claude marketplace, lists 18 tools, and eight of them are named after a platform. Six of the eight end in `_ads`: `google_ads`, `meta_ads`, `tiktok_ads`, `linkedin_ads`, `amazon_ads` and `chatgpt_ads`. The remaining two are `google_analytics` and `klaviyo`.